**What `run_in_background: true` gives the user**

`run_in_background: true` on the `Bash` call that starts the eval runner frees the user of `/claude-api hillclimb` from waiting. A single eval run over a Claude-powered app lasts anywhere from minutes to hours, and with the option set the conversation stays open for questions during that time. A completion notification arrives when the runner exits. One-shot headless `-p` runs do not use the option, because their background work is stopped when the run ends.